# Troubleshooting: a Claude Code subagent isn't using my skill

**Symptom.** You invoked a skill in your main Claude Code conversation and then delegated a task to a subagent. The subagent's work shows no sign of the skill.

**Cause 1: the subagent started with a clean context.** Skills already invoked in the main conversation are not visible to a subagent, because it begins fresh. The exception is a fork, which begins with a copy of your conversation. A subagent that starts fresh can still find and invoke skills through the Skill tool, provided it has that tool.

**Cause 2: the task went to a built-in agent.** Built-in agents such as Explore and Plan don't preload skills. Preloading is available only to custom subagents, which name the skills in the `skills` field of their agent file. To have a skill loaded at startup, define a custom subagent with a line such as:

```yaml
skills: accessibility-audit, performance-check
```

**Cause 3: `Skill` is missing from the `tools` list.** A custom subagent that has a `tools` list needs `Skill` in it to invoke skills beyond those in its `skills` field. Check that the entry is present:

```yaml
tools: Bash, Glob, Grep, Read, WebFetch, WebSearch, Skill
```

**Cause 4: the new custom subagent hasn't been loaded.** A custom subagent is an agent markdown file in `.claude/agents`, written by hand or created by Claude on request. If that directory was absent when the session began, restart Claude Code to load the subagent.

**Related: the `/agents` wizard is gone.** Claude Code v2.1.198 removed it, so create the file directly or ask Claude to do so.